**Video, ad and support tasks from inside Claude**

Running a Stream Lab test, managing an Encoding job, handling a support ticket, streaming video with Player, looking at how ads perform and analyzing Observability data are all tasks that Bitmovin says can be done from Claude. The claim appears in Bitmovin's Claude marketplace listing, which opens with "Your entire Bitmovin platform, now in Claude." The integration that offers these tasks is the Bitmovin connector.